**Q: We run the self-hosted Claude Managed Agents server under our own service manager, no Compose or Helm. The egress gateway port needs a key, so can I leave it open on the internal network?**

Restrict it so that only the gateway can reach it. The egress gateway is the optional proxy between your sandboxes and the internet. The server's listener for it does ask for the gateway's key, but it speaks plain HTTP, and its answers carry stored credential values. By default it uses port 8410 on every interface.

The Compose stack and the server Helm chart both let only the gateway reach this listener. Because you run the server another way, you have to add the same restriction yourself.